**Q: Which parameters does Apollo's enrich-lead skill send to the people match tool?**

The Apollo plugin's enrich-lead skill has Claude call `mcp__claude_ai_Apollo_MCP__apollo_people_match` with all the identifiers available. Each one depends on what is known:

| Parameter | When it is used |
|---|---|
| `first_name`, `last_name` | If the name is known |
| `domain` or `organization_name` | If the company is known |
| `linkedin_url` | If a LinkedIn URL is provided |
| `email` | If an email is provided |
| `reveal_personal_emails` | Set to `true` |

The last row carries no condition in the skill. The others are combined when several apply, so a user who gives a name, a company and a LinkedIn URL has all three passed in the call.